A product manager wants Claude to keep her app's specifications in view whenever she discusses it. She also wants technical documents written and customer comments analyzed by a consistent method. Neither a pile of documents nor a set of procedures covers both needs alone.

Anthropic's "Skills explained" guide suggests combining Projects and Skills when someone wants both persistent context and specialized capabilities. A Project holds static reference material that is always loaded for an initiative. A Skill holds procedural knowledge and executable code that loads on demand.

The guide's example matches her case: a "Product Development" project containing product specs and user research, combined with Skills for creating technical documentation and analyzing user feedback data. She would upload the specs and research to the Project and create the two Skills, which activate only when a task makes them relevant.